# A conversation about roles and MCP tunnels

Mei had just joined a team that uses MCP tunnels, the research-preview Claude Platform feature for reaching MCP servers in a private network. She asked Daniel, an organization admin, why the Claude Console would not let her add one.

"You have the developer role," Daniel said. "It lets you open the **MCP tunnels** page and read tunnel details. Creating or archiving a tunnel, rotating its token and managing its certificates all take the admin role."

He shared his screen at `platform.claude.com/workspaces/default/resources/mcp-tunnels` and stopped at the sidebar. "The workspace picker comes first. A tunnel belongs to whichever workspace is selected when I create it. I also count before adding one, because our whole organization can have only 10 active tunnels."

In the dialog, Mei noticed a switch labeled **Set up programmatic access**, turned off.

"Off is the default," Daniel said. "It connects our tunnel stack, the part we run in our own network, to Workload Identity Federation. I see the switch because my role can manage federation rules. For a role that can't, the Console puts a notice there, and the stack uses the manual flow. Every other step of creation stays the same."

He turned it on, and a **Federation rule** picker appeared.

"Do we need the rule ready in advance?" Mei asked.

"No. I can select an existing rule that has the `workspace:manage_tunnels` scope, or click **Create federation rule** and make one right here."